**How do I see all the RBAC roles in my organization through the Claude API?**

Send a GET request to `/v1/organizations/rbac_roles`. That endpoint is called List RBAC Roles, and it belongs to the Claude API's beta organization endpoints.

```
GET /v1/organizations/rbac_roles
```

It lists the RBAC Roles in the organization. The path ends at `rbac_roles` and carries no role ID, so you don't have to identify a particular role to call it. When you want just one role, the separate Get RBAC Role endpoint adds an `rbac_role_id` to the end of that path.